One agent serves every customer of a software consultancy's issue triage service, but each customer reaches GitHub with a different login. The developer's stopgap was to clone the agent once per customer.

In Claude Managed Agents the agent never carries MCP authentication. It only declares the MCP server (a tool server reached by URL). Credentials, such as the GitHub MCP credential or a Slack OAuth token, sit in a vault, and each session attaches vaults through `vault_ids`. With the Ruby SDK's beta calls:

```ruby
agent = client.beta.agents.create(
  name: "GitHub Assistant",
  model: :"claude-opus-5-6",
  mcp_servers: [
    {type: "url", name: "github", url: "https://api.githubcopilot.com/mcp/"}
  ],
  tools: [{type: "mcp_toolset", mcp_server_name: "github"}]
)

session = client.beta.sessions.create(
  agent: {type: "agent", id: agent.id, version: agent.version},
  environment_id: environment.id,
  async_tools: {type: "enabled"},
  vault_ids: [vault.id]
)
```

The agent is created once during setup and its ID stored. Only the vault changes from customer to customer.